**We have long agent runs still open on Claude Opus 5.6 on cutover day. If moving them to Claude Fable 5.2 were a problem, the API would throw an error, wouldn't it?**

It won't, and that's the trap. Claude Fable 5.2 can't read the thinking blocks (the model's reasoning from earlier turns) that Claude Opus 5.6 produced. The API drops them and returns no error, so your error monitoring stays quiet while the run continues without that reasoning. Let any conversation that depends on its earlier reasoning finish on `claude-opus-5-6`. The opposite direction is safe: a conversation that switches from Claude Fable 5.2 to Claude Opus 5.6 keeps the reasoning.